Suppose a team runs a service and wants AI models to be able to use what it does. The team does not have to implement both halves of the MCP architecture, because real projects typically take on only one. The half that connects to other people's servers, the MCP client, can be skipped. What the team builds, to expose its service's capabilities to models, is just an MCP server.